**Can the SDK iterator step back a page?**

*I figured auto-pagination for Claude Managed Agents sessions would handle both directions.*

It only moves forward. Auto-pagination in the Anthropic SDKs follows `next_page`, the cursor for the following page, in every language. To go back in Claude Managed Agents (beta), do it by hand: read `prev_page` from the response and send that value as the `page` parameter of a new list request. Over HTTP:

```
GET /v1/sessions?page=<prev_page value>
```

This currently works only for `GET /v1/sessions`, the one endpoint that supports backward pagination. There, `prev_page` is `null` on the first page, so check it before sending the request. Other endpoints leave the field out of the response.